**The tenant label on a Claude Desktop export zip file**

A Claude Desktop export zip file for Claude for Government carries your tenant's ID as a label. A tenant is your agency's Claude for Government deployment. During an import on another computer, Claude Desktop checks that the ID on the file matches the tenant you're signed in to. For the move to work, sign in to the same tenant on both the old computer and the new one.